`/legal-clinic:deadlines --add` is a flow in Anthropic's legal-clinic plugin (Claude for Law School Clinics) that checks a due date entered by a student against a plausibility range, meaning a rough window for that type of deadline. If the date falls outside the range, the flow flags it for re-check. The skill does not compute deadlines. Its role is to catch gross arithmetic errors in the student's own work.

```
/legal-clinic:deadlines --add
```